No login is needed to browse one version of Claude's Explore, although people in the EU or UK can't use it because it isn't available in those regions. Anthropic's changelog of December 9, 2026 mentions this open version in addition to the beta page that shows coworkers' shared artifacts on eligible Team and Enterprise plans. The version open to anyone is called the public Explore page.